**Q: The API disabled one of our Anthropic telemetry destinations. How do I get it receiving deliveries again, and can Terraform do it?**

Use the Console or the API to enable it again. A destination's `state` says whether it receives deliveries, and Terraform does not change `state`. The Anthropic Terraform provider shows it as a read-only attribute in the `anthropic_telemetry_destinations` data source.

Running `terraform apply -replace` also gives you an enabled destination, but it carries a risk. The command deletes the old destination before creating the new one, so export stops if the API refuses the new destination.